**Setup answers that a company can't take back itself**

Linking an organization and marking one as **Customer use** are examples of choices that a Claude Platform company has no way to undo by itself. They come up in prompts that start when an approved company goes to portal.anthropic.com, looks under **Programs**, opens the **Enterprise Frontier Safeguards** entry and clicks the setup button on display, such as **Finish setup**. That site is Anthropic's Verification Portal, and the prompts are the setup flow for Enterprise Frontier Safeguards (EFS), a beta program.